A household's Portfolio Drift Analysis can stop at the analysis, when the advisor asks for that alone, or it can be a full rebalance prep followed by a draft rebalance plan, a model mapping and a rationale memo. The document's header declares which of the two scopes applies. That header also names the advisor, but only in the form the advisor supplied; with no name given, the placeholder stays. These rules come from `templates/drift-analysis.md`, part of the portfolio-rebalance-review skill in Anthropic's Claude for Financial Advisors plugin (repository anthropics/claude-for-financial-advisors on GitHub).